**Reference card: refusal fields on the Messages API and in Claude Managed Agents**

Both products use the names `stop_reason` and `stop_details`, but the test for a refusal differs between them.

| | Messages API | Claude Managed Agents |
| --- | --- | --- |
| Value to compare | `stop_reason` itself | The nested `stop_reason.type` and `stop_details.type` |
| Refusal condition | `stop_reason: "refusal"` on a 200 response | At least one of the two is `refusal` |
| When `stop_details` is `null` | For every other stop reason, unless Resumable Messages is turned on, in which case every response has it | On every turn that wasn't refused |

**Truth table for a Managed Agents turn**

| `stop_reason.type` | `stop_details` | Verdict |
| --- | --- | --- |
| `refusal` | `type` is `refusal` | Refused |
| `refusal` | `null` | Refused |
| Another value | `type` is `refusal` | Refused |
| Another value | `null` | Not refused |

The two middle rows are the reason that the condition is an OR. The fields aren't required to match, and either one can be the only indication, so an AND would report both of those turns as not refused.

Rows two and four share the same `null`, yet their verdicts are opposite. Code must survive that `null` when it reaches for `stop_details.type`, and it must still consult `stop_reason.type` before it concludes anything.

**Schemas.** The Claude API reference defines two refusal schemas for Managed Agents under `beta/sessions/events`:

- `beta_managed_agents_session_refusal`
- `beta_managed_agents_session_refusal_stop_details`

Consult those two when writing types for session events. The Messages API has separate entries on `messages`, such as `refusal_stop_details.category` and `refusal_stop_details.explanation`.